`DISABLE_TELEMETRY` and `DO_NOT_TRACK` are two variables for which Claude Code's Remote Control feature has a requirement. Remote Control connects claude.ai/code or the Claude mobile app to a session running on your machine. The variables matter after Claude Code shows `Trusted devices now required — run /remote-control to start a new session`: if you have set either one, check the Remote Control requirement for these variables before you run `/remote-control` to start the new session.